A tool or dataset that a server does not need for its job should not be exposed through that server. This scoping rule applies to every MCP server reached through a Claude Platform MCP tunnel, a feature in research preview. A companion rule concerns who may access data: operators want authorization per user at the data layer, plus a further defense layered over the tunnel's transport authentication. Both benefits come from configuring each upstream MCP server to require OAuth, following the MCP authorization spec.